**Which Anthropic SDK languages have refusal-fallback examples?**

*We run services in Java, Ruby and PHP, all calling Claude. Before I plan fallback work, I want to know whether each team has an official sample to start from.*

All three teams are covered. The refusal-fallback (`fallbacks`) examples appear under `examples/` in every Anthropic SDK repository except Rust, so Python, TypeScript, Java, Go, Ruby, C# and PHP all have them.

The examples cover three things:

- registering the client-side middleware
- fallback state
- the server-side `fallbacks` parameter

Point each team at its own repository: `anthropic-sdk-java`, `anthropic-sdk-ruby` and `anthropic-sdk-php`. Should you add a Rust service later, its repository has example programs but not these refusal-fallback ones.